**Q: Only about half of our customers have EFS. How should we split them across Google Cloud projects?**

Reserve the EFS project for end customers who have EFS, and send everyone else through other projects. On Claude Models on Google Cloud (Google managed), a project with Enterprise Frontier Safeguards (EFS, in beta) turned on refuses requests without an active user profile, on the models that EFS covers. A user profile is the per-customer record whose ID travels in the `anthropic-user-profile-id` header, and it is active when `programs.efs.status` is `active`.

Your company's own traffic, such as a staging build or an internal tool, also belongs in a project other than the EFS one.